A tour-guide marketplace wants its itinerary agents to prove who they are when they call internal tools. The developer began by adding only the list of services that should get tokens, and wondered what else was mandatory.

In self-hosted Claude Managed Agents, agent identity is the feature that issues signed agent tokens. Any one of its settings turns it on, including `agent_identity.direct.audiences` or `agent_identity.actor.enabled`. From then on, the server needs two things.

The first is `agent_identity.issuer`, an `https://` URL such as `https://agents.example.com`. It has no default, and every agent token carries it as the `iss` claim.

The second is exactly one home for the signing key under `agent_identity`: `key_file` for a PEM private key on disk, `key_secret` for one in your secret manager, or `kms_key` for a key management service. Setting none or several doesn't meet the requirement.